# Anthropic's Policy on Government Requests for User Information

Anthropic, the company behind Claude, has a policy for cases in which a government asks it for information about the people and organizations that use its services. The policy follows from two values that Anthropic calls paramount: trust and transparency.

## The default rule

Anthropic does not disclose information in response to a government request unless the request comes through valid legal process. Anthropic's examples of valid legal process are a validly issued subpoena and a validly issued warrant. The fact that a request comes from a government is therefore not enough, by itself, to obtain disclosure.

## Who is covered

The rule protects two groups: Anthropic's customers and the end users of Anthropic's services. Information about either group is subject to the same legal-process requirement.

## Review of each request

Validity is checked rather than assumed. Anthropic evaluates every government request for user information to ensure that it is legally valid, so the review takes place request by request.

## The exception

Anthropic will depart from the legal-process requirement in one described situation. If it believes that there is an emergency that may result in imminent physical harm or death, and that providing the information without delay may avert that emergency, it will make an exception to the policy. Outside such an emergency, disclosure of customer or end-user information to a government depends on valid legal process.